An IT administrator keeps a folder of screenshots from the admin console as her record of how Claude is set up for her company. A colleague points out that a screenshot shows what someone configured, which is not always what actually applies.

The Compliance API endpoint "Get effective organization settings" answers the question she cares about:

```
GET /v1/compliance/organizations/{organization_id}/settings
```

It returns the settings currently in force for the given organization, meaning the enforced state after all policies are applied. That state may differ from what is configured in the admin console, so a mismatch between her screenshots and the response is possible.

The response has a limit she should keep in mind. It does not reflect restrictions that come from a member's role, so a setting reported as on does not show whether a particular member's role limits it.